A formatting hook runs whenever Ingrid uses Claude Code on her laptop. After she handed her data pipeline work to Claude in the cloud, the repository's written conventions were still followed, but the hook never fired.

That matches how cloud threads start in a Claude Code project, a feature in public beta on Pro, Max, Ultra, Team, and Enterprise plans. A cloud thread is a worker session that runs in the cloud. It begins with the project's repositories, files, instructions and memory, along with the `CLAUDE.md` in each of the project's repositories.

It doesn't receive the repositories' `.mcp.json` servers, nor the hooks, permission rules, and `env` in their `.claude/settings.json`. Nothing from the Claude Code setup on Ingrid's own machine carries over either. A rule that every new thread must see can go in the project's instructions.